Mei maintains a Model Context Protocol (MCP) server for a library catalog, and its users connect through clients backed by different model vendors. Out of habit she labeled lookup output with a third speaker name, "tool".

MCP sampling, which lets a server request model generations through the client, is designed to work across LLM provider APIs such as Claude, OpenAI and Gemini. It uses two roles only: "user" and "assistant". The model's tool use requests arrive in `CreateMessageResult`, the client's answer to a sampling request, with the "assistant" role. Tool results go back in messages with the "user" role, and those messages cannot contain other kinds of content. Mei changes her label to `"role": "user"`.

The feature is deprecated as of protocol version 2026-07-28, so new implementations SHOULD NOT adopt it and existing ones SHOULD migrate to direct integration with LLM provider APIs.